**The Server-side Auto mode checks toggle in the in-app configuration window**

The **Server-side Auto mode checks** toggle, under **Connection** in Claude Desktop's in-app configuration window, sets `inferenceGatewayAutoModeServerChecks`, the key for the model provider's review of Auto mode actions on an LLM gateway. To turn the setting off where the toggle already shows off, turn it on and then off. After that, use the **Export** menu to get a profile to deploy, or click **Apply Changes** and **Save & Restart** on a device that takes its settings from the window.